During a pre-release pass on a travel booking app, a QA tester files a bug: tapping a link inside the Zoom Virtual Agent chat on iOS opens the address somewhere nobody intended. The engineer who picks up the ticket needs to know where link handling should be decided.

For a URL that opens unexpectedly, the virtual-agent iOS troubleshooting guide in the partner-built Zoom plugin (part of Anthropic's knowledge-work-plugins repository) points to `decidePolicyForNavigationAction`. Its advice is to branch explicitly there, so that the app's own code states what happens to each navigation.

The guide adds that `_blank` and `window.open` paths should be handled as separate cases. In practice, the engineer checks that `decidePolicyForNavigationAction` contains explicit branches and that links opened by way of `_blank` or `window.open` get their own handling.